Anthropic's clinical-trial-protocol skill (anthropics/healthcare repository) names six circumstances for terminating a clinical study early:

1. An unacceptable safety profile, where the rate or severity of serious adverse events (SAEs) exceeds acceptable risk.
2. Futility, where an interim analysis shows a low probability of achieving the study objectives.
3. External data from other studies that renders the study obsolete or unethical.
4. A termination request from FDA or another regulatory body.
5. A sponsor decision for business, financial or strategic reasons.
6. Inadequate enrollment within a reasonable timeframe.